Interleaved thinking is reasoning that Claude does between tool calls. It's related to progress updates but separate from them: a progress update is a short note written for the person watching the agent, and it isn't reasoning. One Messages API response can contain interleaved thinking, progress updates, or both. The display setting for progress updates is in beta.